**Q: I'm new to this. If we put one of the customer-facing agents from Claude's commerce blueprint into our app, what can it help shoppers with?**

Anthropic's blueprint for commerce agents on Claude calls these consumer agents. A consumer agent embeds a conversational layer in a company's app to help customers move from intent to the cart. Five skills are listed for it:

- Catalog search and discovery
- Planning and shopping lists
- Cart actions and checkout
- Customer care
- Personalization and memory

Anthropic's retail and marketplace demo shows several of these together. A shopper asks for a home office setup for under $800, and the agent searches the catalog, weighs the trade-offs, and builds the cart. It also remembers details for next time, such as a small apartment with no storage.